When budgeting the retry of a refused Claude request on a second model, split the tokens into two groups. Anything that the refused request did not read from cache costs the usual model price, and that includes a partial response sent back, which counts as normal input. Tokens that it did read from cache can be charged at the second model's own cache read price, a figure that varies from model to model, in place of the write price. That repricing happens when the retry redeems a token from fallback credit, a Claude Platform beta.